Marek, a data analyst, wants to count how many Model Context Protocol (MCP) servers are publicly listed. He asked the MCP Registry for 100 entries, received 100, and can't see how to reach the rest.

The `GET /v0.1/servers` endpoint of the MCP Registry REST API (in preview) uses cursor-based pagination, in which a response carries a marker pointing to the following page. The first request sets a `limit`:

```bash
curl "https://registry.modelcontextprotocol.io/v0.1/servers?limit=100"
```

The reply holds a `servers` array and a `metadata` object:

```jsonc
{
  "servers": [ /* ... */ ],
  "metadata": { "count": 100, "nextCursor": "com.example/my-server:1.0.0" }
}
```

Marek passes the `nextCursor` value back as the `cursor` query parameter to get the next batch, and repeats this for later pages:

```bash
curl "https://registry.modelcontextprotocol.io/v0.1/servers?limit=100&cursor=com.example/my-server:1.0.0"
```